**Q: How does the Finance Email Tracker example in the email-agent demo decide what an email is about? I figured it sends the whole message to the model.**

It sends only part of it. The tracker is an example TypeScript listener (an event-triggered script) in the UI State and Components Specification of the email-agent demo (anthropics/claude-agent-sdk-demos). Its prompt contains `email.subject`, `email.from` and the first 1000 characters of `email.bodyText`. The call passes that prompt, a JSON schema and `model: "haiku"` to `context.callAgent`:

```typescript
const classification = await context.callAgent({
  prompt: `Analyze this email and extract financial information:
Subject: ${email.subject}
From: ${email.from}
Body: ${email.bodyText?.substring(0, 1000)}

Is this a financial email (receipt, invoice, payment confirmation)?
If yes, extract: amount, category, type (expense/income), date.`,
  schema,
  model: "haiku"
}) as FinancialClassification;
```

Here `schema` stands for the JSON schema that the example writes inline. The result is cast to `FinancialClassification`, an interface declared in the same file.